**Our books have one catch-all "Inventory Asset" account, and we'd rather keep gains and losses together. How does the TRES Finance ERP rule skill handle those two things?**

Both come up in the account gap analysis of `tres-erp-rule-suggestions`, the step that checks the chart of accounts for missing accounts before rules are designed. If only a generic "Inventory Asset" account exists, the skill tells Claude to recommend creating per-asset or per-wallet accounts for the significant assets or wallets. On gains and losses, the skill lists a gain account and a loss account as required, but it notes that some organizations prefer a single combined Realized Gain/Loss account, so Claude is told to ask which you want.